`ResultError` is the exception that the Python Agent SDK raises when a single-shot `query()` call ends with an error result, such as a turn-limit error. It subclasses `ProcessError`, which in turn derives from the SDK's base exception `ClaudeSDKError`, so an existing `except ProcessError` handler catches it as well. The class requires Python Agent SDK 0.2.140 or later.